**Reading the Legacy ZDR exception as a logical condition**

Claude Managed Agents, a beta API on the Claude API and Claude Platform on AWS, is not eligible for zero data retention (ZDR). The rule has one exception, worded as "self-hosted Managed Agents under Legacy ZDR". That phrase contains two tests joined by AND:

- **A:** the Managed Agents deployment is self-hosted.
- **B:** it falls under Legacy ZDR.

Going through the four combinations gives this result:

| A: self-hosted | B: Legacy ZDR | ZDR exception applies | HIPAA status |
| --- | --- | --- | --- |
| No | No | No | Not eligible |
| No | Yes | No | Not eligible |
| Yes | No | No | Not eligible |
| Yes | Yes | Yes | Not eligible |

The third row is the one that is easiest to misread. Running prebuilt workers on your own machines satisfies test A only, and self-hosting without Legacy ZDR is not listed as ZDR eligible.

The last column never changes. HIPAA is a separate status, and for Managed Agents it is "Not eligible" across every sub-feature. Prebuilt self-hosted workers are one of those sub-features, so they inherit that status. Even in the fourth row, where both tests pass, the effect is limited to zero data retention. No exception is stated for HIPAA, so neither A nor B is an input to that column.